# Code review: retry logic for project tags requests in Python

A teammate submitted this Python helper to decide whether to resend a failed request to the Claude Admin API's project tags endpoints, which are in beta:

```python
def should_resend(status):
    return status in (400, 404, 429, 503)
```

**`404` is too broad.** A `404` for one project or tag key means that the API can't find it, so the ID needs checking. The exception is a project created moments ago, which can return `404` for a short time. The SDK doesn't retry that case, so our code has to. No other `404` for a project should be retried.

**`400` doesn't belong here.** With no error code, a `400` points to a malformed body or query parameter, a broken limit on tag keys in a request or tags on a project, or an ID without the prefix that the endpoint expects. The ID from a classic project's URL is one such ID. All of these call for a corrected request.

**`429` needs a wait.** The `retry-after` header gives the number of seconds to pause before sending again.

**`503` is correct.** After a `503` on a `POST`, the change might already be in place, and a repeat leaves the same result.

The revised helper takes the response's status and headers, plus a flag that our code sets when it has just created the project:

```python
import time

def should_resend(status, headers, project_just_created):
    if status == 429:
        time.sleep(float(headers["retry-after"]))
        return True
    if status == 503:
        return True
    if status == 404:
        return project_just_created
    return False
```